**`GIT_SSL_CAINFO` for a private certificate authority**

`GIT_SSL_CAINFO` points git at a PEM file of your certificate authorities (CAs). On a Claude Code self-hosted runner that uses Anthropic-managed git, it is one of two working ways to trust a private CA, such as the one a TLS-inspecting proxy signs with:

```
GIT_SSL_CAINFO=/etc/ssl/corp-ca.pem
```

The other way needs no variable: install the CA in the runner host's system certificate store. The runner's handling of the variable requires Claude Code v2.1.283 or later. Self-hosted environments are in public beta on Team and Enterprise plans.